**A colleague who set up our Claude Tag weekly report left the company last month. I figured her scheduled jobs would die with her departure, but the report keeps showing up. Is that a bug?**

That is expected behavior. The report is a routine, a recurring task that Claude runs on a schedule, and Claude Tag routines belong to the channel. A routine keeps running even after the person who created it leaves the channel or the organization. You aren't stuck with it, because anyone still in the channel can pause or stop it. Send `@Claude !scheduled` to list the channel's routines, then name the one you want ended, such as "stop the weekly report."